"no key of this name is read at this place" is the opening of a refusal message from Claude Approvals, the GitHub pull request check that reports who still has to approve. It concerns a key in a policy file such as `.claude/approvals.yml`. Check two things about that key: its spelling, and the level at which it sits. Compare both against the policy file's top-level keys and its rule keys. Fix the key, since a single refusal leaves the entire policy file unusable.